**Does Tribe AI begin from scratch with every new client?**

Not according to its CTO. Pooja Brown said in Anthropic's case study that each time Tribe AI walks into a new account, "we're not starting from zero. We're already starting from 60." The reason she gave is that Tribe brings along the patterns, tooling and lessons from everything it has already built. She made the comment right after describing Tribe's shared knowledge system, which records engineers' decisions as they make them so that people joining a team or account can pick up the context.